Claude Cowork handles the coordination that follows customer interview outreach, according to Anthropic's Founder's Playbook. As responses come in, it connects to Gmail and Google Calendar via MCP (Model Context Protocol) to manage the thread, handle scheduling requests and get interviews on the calendar. The guide adds that Claude Cowork generates follow-up drafts on a defined cadence, for instance a day-seven follow-up for contacts who haven't responded, and updates the founder's tracking sheet as each step completes.